# `PreToolUse` configuration for checking `rm` (macOS/Linux)

This `PreToolUse` hook configuration for Claude Code on macOS or Linux sends `rm` commands to a checking script before they execute:

```json
{
  "hooks": {
    "PreToolUse": [
      {
        "matcher": "Bash",
        "hooks": [
          {
            "type": "command",
            "if": "Bash(rm *)",
            "command": "${CLAUDE_PROJECT_DIR}/.claude/hooks/block-rm.sh",
            "args": []
          }
        ]
      }
    ]
  }
}
```

The `matcher` selects Bash tool calls and Monitor commands. The `if` rule restricts the handler to Bash subcommands matching `rm *`. The handler has type `command` and runs `block-rm.sh` from the project's `.claude/hooks` folder, with an empty `args` array.